**Q: Half our roadmap relies on things landing from somewhere else, and we keep getting surprised. How does the roadmap-update skill say to stay on top of that?**

The roadmap-update skill in Anthropic's Product Management plugin starts with visibility: list all dependencies explicitly in the roadmap. Each one then gets an owner who is responsible for resolving it, a "need by" date marking when the depending item needs it resolved, and a contingency plan for what to do if it slips.

Two further pieces of advice come with reasons. Build buffer around dependencies, because the skill considers them the highest-risk items on any roadmap. Flag dependencies that cross team boundaries early, because those require coordination.